**Q: Are `extract_file_ids` and `download_all_files` part of the Anthropic Python SDK? I want to save what a Claude Skill generated.**

They come from `file_utils`, a local module in the Claude Cookbook's skills directory that the tutorial "Introduction to Claude Skills" (October 14, 2025) imports after adding the parent directory to the Python path. `extract_file_ids(response)` returns the file IDs in a beta Skills response, `download_all_files` saves every file with a filename prefix, and `print_download_summary` prints a summary of the downloads.

```python
from file_utils import download_all_files, extract_file_ids, print_download_summary

file_ids = extract_file_ids(excel_response)
if file_ids:
    results = download_all_files(
        client, excel_response, output_dir=str(OUTPUT_DIR), prefix="budget_"
    )
    print_download_summary(results)
```

Here `client` is the `Anthropic` client, `excel_response` comes from `client.beta.messages.create()` with the `xlsx` skill, and `OUTPUT_DIR` is the output folder. The tutorial's spreadsheet lands at `outputs/budget_*.xlsx`.